A life scientist learning to use Claude can progress through six stages, opening with "Lay the groundwork" and closing with "Set benchmarks for the progress that matters to you." Between them come "Give AI the context and goals it needs," "Build good habits for working with AI," "Learn to work agentically" and "Find the edge of Claude's evolving capabilities." These are the sections of AI Fluency for Scientists, a Claude Academy course in beta.